A QA engineer on a logistics-dispatch assistant needs a clear pass or fail signal after old turns are summarized. The app uses Claude Fable 5.1 with compaction, the Claude API's beta summarization feature. That model's prefix check compares each returned thinking block with the conversation it came from.

She sets `thinking.block_binding.prefix_mismatch_behavior` to `"error"` on the first request after the swap, sending the beta headers `compact-2026-09-04` and `thinking-binding-controls-2026-08-01`. The result reads as follows:

- **Pass:** status 200 with an empty `input_transformations` array. No thinking block failed the check, and none was dropped.
- **Fail:** status 400 with a message that the block is bound to a different conversation. A thinking block failed the check.

The 400 message opens with the path of the first block that failed, which tells her where in the request to look. Her pass condition covers both the status code and the empty array.